**Keeping a single-purpose chatbot on topic**

A chatbot made for a specific use case needs some control over its answers, because the model underneath is general-purpose. Consider a bot that helps people host Postgres on AWS: it should cover setup steps and related AWS services while avoiding competitors and subjects outside cloud hosting. With Claude on Amazon Bedrock, the tool for this control is the system prompt, developer-written text that makes Claude a specialized assistant that keeps to set guidelines.